"I know my usual key won't work for these calls, so where does the right credential come from?" asks a freelance developer hired to tidy up a design agency's Claude organization. She is about to use the beta Service Accounts endpoints of the Claude API, under `/v1/organizations/service_accounts`, and those require an OAuth access token with the `org:admin` scope.

There are two places to get that token. The first is a login command that names the scope explicitly:

```
ant auth login --scope org:admin
```

The second is a workload identity federation rule; workload identity federation is abbreviated WIF, and the Claude API reference points to the guide "Manage WIF with the Admin API" for it. A token from either route satisfies the requirement as long as it carries the `org:admin` scope. An Admin API key is not a third option, since these endpoints do not accept one.